**Three values for `permission_policy`, and I can't tell which should be my go-to. What does each do?**

In Claude Managed Agents (beta), each tool's permission policy tells the server how to treat a call. `always_allow` lets it run, `always_ask` holds it until you approve, and `auto` has the server evaluate it. Choose `auto` for most tools. Switch a tool to `always_ask` when you cannot undo its changes outside the sandbox, or when relayed end-user text or text in a tool result should not be enough to make it run. The field is `permissionPolicy` in Java and PHP and `PermissionPolicy` in C# and Go. In Python, one tool's entry in the agent toolset's `configs` looks like this:

```python
{
    "name": "write",
    "enabled": True,
    "permission_policy": {"type": "auto"},
}
```